**Where do I find audit records of Claude API calls in GCP? Anthropic managed offering.**

Look in Cloud Audit Logs for your Google Cloud project. It records API activity for Claude Models on Google Cloud (Anthropic managed), and the entries appear under the service name `claude.googleapis.com`, which is the service that serves this offering's API.

Two limits are worth knowing. The entries cover only requests that pass through `claude.googleapis.com`, so activity that doesn't go through that service isn't recorded there. Also, most routes, including messages, write to Data Access logs, which are off by default, so those calls go unrecorded until you turn Data Access logs on.